**When `ENABLE_TOOL_SEARCH` fails to turn tool search on**

A Claude Code user may set `ENABLE_TOOL_SEARCH` and still see no deferral of MCP tools, because another variable takes priority over a user's own value. Only an organization's managed settings can keep on-demand tool loading active alongside it, and that needs v2.1.227 or later and depends on the sign-in and connection method. The desktop app's Code tab is an exception to the block. The overriding variable is `CLAUDE_CODE_DISABLE_EXPERIMENTAL_BETAS`.